# Five Misconceptions About Claude API Prompt Caching, Corrected

Prompt caching lets the Claude API cache a request's large context. These corrections use Python SDK syntax.

**"It always saves 90%."** The figure is a ceiling. Caching large context reduces costs by *up to* 90%.

**"Every cached piece needs its own annotation."** Automatic caching requires none. Passing `cache_control={"type": "ephemeral"}` as a top-level argument to `client.messages.create` makes the API cache the last cacheable block in the request.

**"A tiny edit costs only a tiny part of the cache."** Caching is a prefix match, where the prefix is the leading portion of the request. Alter one byte anywhere in that portion and everything after the alteration is invalidated.

**"Caching is a switch, so request layout is irrelevant."** Prefix matching makes layout an architectural matter with three concerns: keeping the system prompt frozen, sending tools in a deterministic order, and deciding where volatile content goes. A value such as `datetime.now()` inside the system prompt silently defeats the cache.

**"An entry lasts until I remove it."** Entries have a time-to-live (TTL). Without a `ttl` key the default is 5 minutes, and `"ttl": "1h"` extends it to 1 hour. Both values appear below in the form used on a content block:

```python
five_minutes = {"type": "ephemeral"}
one_hour = {"type": "ephemeral", "ttl": "1h"}

system = [{
    "type": "text",
    "text": "You are an expert on this large document...",
    "cache_control": one_hour,
}]
```

To test any of these in practice, repeat a request with an identical prefix and inspect `response.usage.cache_read_input_tokens`.